Assigning a document to one of a set of known types is one job, and breaking its pages into separate pre-defined sections is another. In the first the types are already known, and in the second the sections are set beforehand. A plugin in the Claude marketplace connects Claude to a service whose listing names both jobs, classifying and splitting, as capabilities. The service and its plugin are called LlamaParse.